# Troubleshooting: /ship didn't commit or push in a terminal

**Symptom:** you typed `/ship` in Claude Code, expecting it to commit your work, push your branch, and open a pull request, and some or all of that didn't happen. Check these causes.

**The repository is public.** `/ship` makes no commit there. In a terminal, it pushes commits that already exist on a branch other than the default branch, and opens a pull request if none is open. Commit the change yourself on such a branch.

**A file name looks like a secret.** In a repository that isn't public, an uncommitted file such as `.env` stops `/ship` from committing or pushing anything itself.

**The branch's open pull request is someone else's.** `/ship` itself leaves your work uncommitted and unpushed. Be aware that if a watch (Claude's ongoing work on the pull request) follows, your unpushed commits can go up with Claude's next push.

**Your session type isn't covered on this host.** GitHub gives the commit, push, and replies to everyone who has `/ship`. GitLab, Bitbucket, and Azure DevOps don't offer them with a Claude API key or in a HIPAA-ready organization, and don't yet offer them through a Claude apps gateway or a cloud provider such as Amazon Bedrock. Such sessions can get a review and a limited watch.

**An ask rule covers `git push`, or a managed hook covers shell commands.** On GitLab, Bitbucket, and Azure DevOps, `/ship` leaves the commit and push to you. This isn't the cause on GitHub, where `/ship` still does both.

**The sandbox is on.** GitHub needs an HTTPS remote. The other three hosts need an HTTPS remote plus auto mode, and an admin's locked domain list can stop the push.